**Q: What credential goes in the Authorization header for workspace rate limits on claude.googleapis.com? My Anthropic key?**

Use a Google Cloud access token there. For List Workspace Rate Limits on Google Cloud (Anthropic managed), Anthropic's curl example authenticates with a token printed by the `gcloud` command-line tool instead of an Anthropic API key:

```bash
-H "Authorization: Bearer $(gcloud auth application-default print-access-token)"
```

The shell runs `gcloud auth application-default print-access-token` and places its output after `Bearer`. Keep the double quotes, so that the shell performs the `$(...)` substitution. The header has the same form as in the call to `api.anthropic.com`, which sends `Authorization: Bearer $ANTHROPIC_API_KEY`, and only the value differs. The request goes to `https://claude.googleapis.com/v1/projects/$ANTHROPIC_GOOGLE_CLOUD_PROJECT/locations/global/claudeOrganization/invoke/v1/organizations/workspaces/$WORKSPACE_ID/rate_limits`.